# Troubleshooting Spend Caps on Claude Managed Agents Sessions

These entries concern the session budget in Claude Managed Agents (beta `managed-agents-2026-04-01`), a hard spend cap stored in a session's `budget` field.

**The work paused far sooner than expected.** Check the units. `max_list_cost.amount` is an integer string of cents, so `"25"` caps the session at twenty-five cents. For $25.00 write `"2500"`, and for $40.00 write `"4000"`.

**Work is paused at `budget_reached` and needs to continue.** Update the budget on the session. When the API accepts the update, the paused work resumes. The new amount has to be above the list cost consumed so far.

```bash
curl -X POST https://api.anthropic.com/v1/sessions/$SESSION_ID \
  -H "Content-Type: application/json" \
  -H "x-api-key: $ANTHROPIC_API_KEY" \
  -H "anthropic-version: 2026-10-21" \
  -H "anthropic-beta: managed-agents-2026-04-01" \
  -d '{ "budget": { "type": "limit", "max_list_cost": { "amount": "4000", "currency": "USD" } } }'
```

**You want the cap in another currency.** That is not supported: `currency` accepts only `USD`. The cap is also counted at list prices, so compare it with list cost.

**A running session has no cap, and you want to add one.** A budget can be introduced only when the session is created. For a capped run, create a session with `budget` in the `POST /v1/sessions` body, beside fields such as `agent`, `environment_id`, `"async_tools": {"type": "enabled"}`, `title` and `resources`. The `agent` value can be `{"type": "agent", "id": "agent_abc123", "version": 1}` or that object with `version` left out.

**You removed the cap and want it back.** Posting `{"budget": null}` to `/v1/sessions/$SESSION_ID` deletes the cap entirely, and the deletion is permanent for that session. No later request can re-add a budget to it.